**Making sure a long export can be answered as running**

A data export that takes many minutes is best answered at once with a running result, a `tool_result` marked `status: "running"`, and completed later. On the Claude Messages API, that fails if programmatic tool calling lets Claude's code invoke the export tool, since a call from code needs a final result. The fix sits in the tool definition, where the export is restricted to direct calls from Claude. Leaving out `allowed_callers` does this, and so does setting it to `["direct"]`.